# Decision guide: stored settings or effective settings for a Claude Tag Slack channel

Get Slack Channel, the beta Claude API endpoint at `GET /v1/organizations/claude_tag/slack_channels/{id}`, always answers with a `BetaClaudeTagSlackChannel` object, which describes a Slack channel set up for Claude Tag. What changes from call to call is the meaning of the object's `settings` field. An optional boolean query parameter, `include_inherited`, selects between two views.

| Your question | Request | What `settings` holds |
|---|---|---|
| What does this channel itself store? | Omit `include_inherited`, or send `false` | Only the channel's stored settings |
| What is in force in this channel? | Send `include_inherited=true` | The settings that apply once the levels above the channel are accounted for |

**Choose the default view** when you care about the channel's own configuration. A null setting in this view has a precise reading: the channel has not set it, so the channel inherits it.

**Choose the inherited view** when you need the values that apply. Each member of `sources` then names the settings level that a value comes from. This view carries one condition to plan for: if a settings level cannot be read, the API does not resolve against it, and the request fails with HTTP 503.

**In both views**, the question "is this value the channel's own or inherited?" belongs to `sources`. That object reports the settings level behind each value whichever option you pick, and a caller is meant to make the distinction from the source. Checking whether a value is null is not the test.